**Q: I'm porting our MCP server to the 2026-07-28 spec. We read `Mcp-Session-Id` and show each connection a different tool list. Where did that header go?**

It was removed. Model Context Protocol (MCP) specification revision 2026-07-28 dropped protocol-level sessions, along with the `Mcp-Session-Id` header, from the Streamable HTTP transport (SEP-2567). Your per-connection tool list is affected too. Under this revision the list endpoints `tools/list`, `resources/list` and `prompts/list` no longer vary from one connection to another, so a design that changes the advertised tools, resources or prompts according to the connection doesn't carry over. If you also used the session to keep state between calls, the replacement is an explicit handle that your server mints and that is passed as an ordinary tool argument.